**I already have a Claude Managed Agents session open in Python. How do I give it a graded task with up to five tries instead of the default?**

Send the session a `user.define_outcome` event and set `max_iterations` to 5. The default is 3 and the maximum is 20. Here `session` is your existing session and `RUBRIC_MD` is a Markdown string of explicit, independently gradeable criteria:

```python
client.beta.sessions.events.send(
    session_id=session.id,
    events=[
        {
            "type": "user.define_outcome",
            "description": "Build a DCF model for Costco in .xlsx",
            "rubric": {"type": "text", "content": RUBRIC_MD},
            "max_iterations": 5,
        }
    ],
)
```

The agent starts working when the event arrives, so do not follow it with a `user.message` kickoff.